Three aspects of the advisor model's work can be tuned in the Claude API's beta advisor tool, where a lower-cost executor model consults a more intelligent model for planning. A developer can limit how often the advisor is consulted in a request, limit how much it outputs per call, and have its prompt cached. Those controls are `max_uses`, `max_tokens` and `caching`, in that order. All three are optional and belong on the `advisor_20260301` tool definition.